On a Compliance Access Key, `read:compliance_user_data` opens both content and user information in Claude's Compliance API. The content is user chats, messages, files, projects, and session metadata and transcripts. The user information is organization users, user preferences, and group members. The reach is wide: such a key can read every chat, file, project, and session transcript in every organization that it covers, including content the primary owner has not seen. Treat it like a production database credential.